An engineer at a bike tour company is deciding whether a location connector for Claude has the right building blocks for routing, travel times, height data and place lookup. She wants the actual tool names before she commits. The Mapbox connector's listing in the Claude marketplace publishes its tools, and among them are:

```
directions_tool
matrix_tool
isochrone_tool
map_matching_tool
elevation_tool
category_search_tool
category_list_tool
ground_location_tool
```

The listing gives these tools by name. Separately, it describes the connector as handling driving routes, travel times, reachability areas for a given travel time and address finding, and one of its example prompts asks for an elevation profile. She can check the names against the jobs her tours require.